**Q: The Zoom plugin's Electron skill is something I invoke myself, like its `/start` workflow, right?**

No. In the partner-built Zoom plugin in Anthropic's knowledge-work-plugins repository, the `zoom-meeting-sdk-electron` skill is marked as not user-invocable. Its frontmatter sets that flag and lists six trigger phrases:

```yaml
user-invocable: false
triggers:
  - electron meeting sdk
  - zoom meeting sdk electron
  - embed zoom in electron
  - electron zoom bot
  - zoom node addon
  - zoom raw data electron
```

The phrases cover the SDK by name, embedding Zoom in Electron, an Electron Zoom bot, the Node addon and raw data. `/start` is one of the plugin's explicit slash workflows, and it routes a Zoom app idea to the right product and build path.